Load tests at a parking-payment startup run in their own Claude Console workspace, named for the purpose. The on-call engineer wants Claude traces from every other workspace in the team dashboard, and he has been thinking about filter rules on the monitoring side to throw the test noise away.

He can make that choice at the sending end. Each OpenTelemetry destination, which is an observability platform's OTLP endpoint plus its authentication, has a **Workspaces** field that determines whose spans it receives. There are three options: **All**, **Selected**, and **All except**.

For this case, he picks **All except** and names the load-test workspace. A team that wanted traces from only one or two workspaces would use **Selected**, and **All** covers every workspace. Adding or changing a destination takes the admin role.